An Artifact, as Anthropic's Compliance API defines it, is one of two things. It can be a page or site from a Claude product such as Claude Code, chat or Cowork. It can also be a document made from one of Anthropic's built-in Artifact types, which include Claude Docs, Slides and Design. The API represents an Artifact with the `ArtifactListResponse` object, whose `artifact_type` field says which kind it is.